**I mostly care about scripts and rendering. Which of the Affinity MCP server's tools cover those?**

Six of the eleven tools do. The Affinity MCP server is the local connector between Claude and the Affinity by Canva desktop app, and four of the tools on its Claude marketplace listing deal with scripts: `execute_script`, `list_library_scripts`, `read_library_script` and `save_script_to_library`. Three of those four names refer to a library of scripts, and the listing separately says favourite workflows can be saved as reusable scripts in Affinity's Scripting panel. Rendering is covered by two tools, `render_spread` and `render_selection`. The remaining five tools relate to the SDK.